Appearing in an ERP says only that a company is a vendor; it does not say which commodities the company is approved for. So a vendor found only there gets marked "not confirmed approved". The reverse gap matters too: an approved supplier ID that the vendor records lack may have no name or contact, and the buyer should hear that before any draft is written. Such an entry is marked "approved in Plant context, not found in vendor records". Both labels belong to the step 8 candidate list in Claude for Manufacturing's `supplier-quote-request` skill.